How much `/code-review` says about pull requests that have no known bug is measured as an average per review, for instance "4.1 comments per review of a healthy PR, 0.3 of them important." Nits add to the figure, as do pre-existing bugs, even though a review can hide both kinds. A comment stops counting once you have labeled it a real bug. In Claude Code's public beta `/eval-builder` command, this measurement is the Noise score.